**A test run crashes the shell: what goes back to Claude?**

Picture an agent built on the Claude API bash tool (`bash_20250124`) whose shell process dies partway through a build. Because the application owns that shell, only the application can report the breakage. It replies with the usual `tool_result` block, the block that answers Claude's `tool_use` request, and writes the error message into `content`. One more field turns the reply into a failure report: `is_error`, with the value `true`. A command that fails in a healthy session is reported the same way.

```python
tool_results.append(
    {
        "type": "tool_result",
        "tool_use_id": content.id,  # id of Claude's tool_use block
        "content": error_message,   # text describing the failure
        "is_error": True,
    }
)
```